A researcher who wants to examine a protein, a molecule, a genome track, a map of single cells, gene expression results or an animation while keeping the conversation with Claude in view can select that result in Claude's answer. It then opens beside the chat, ready to explore and to ask questions about. This works on a computer once Claude Science has been added to Claude, and the feature is called interactive viewers.